A bike repair shop owner named Tobias has gotten good at wording requests to AI and refining the answers. Still, he tends to start chats on impulse and paste results straight into use, with no step before or after the conversation.

What he lacks is the Delegation-Diligence loop from the 4D Framework, taught in Claude Academy's AI Fluency for Small Businesses course. It is the outer loop that frames every AI interaction. Delegation comes first: Tobias decides upfront what is right to hand off. Diligence comes afterward: he takes responsibility for what comes back.

The framework's other two dimensions do the work in between. Description is communicating his vision so the model can act on it, and Discernment is judging the response and feeding that judgment forward. Tobias already practices those two, so his change is to add a decision before each chat and a check after it.